A `read:org_audit` key has no one-scope successor under Centralized Management, the enrollment that allows admin keys across all organizations under a parent. On the replacement key, created at admin.claude.com, select these scopes instead:

- `read:compliance_activities`
- `read:compliance_user_data`
- `read:compliance_org_data`
- `read:rbac_groups`

A program that reads members, invites, or custom roles additionally needs a `read:members` key created in each organization.